**Where the order API key should live**

One way to let an agent check an order is to hand it `bash` and an API key. Claude Managed Agents (beta) offers a narrower route: the agent supplies an order ID, and your application, which holds the key, does the lookup. Before answering, the application verifies that the ticket's sender owns the order. A tool that only reads and whose calls are checked this way can remain on the `always_allow` permission policy. The mechanism is a custom tool, added to `tools` like this in Python:

```python
tools = [
    {
        "type": "custom",
        "name": "lookup_order",
        "description": "Look up one order by its ID.",
        "input_schema": {
            "type": "object",
            "properties": {
                "order_id": {
                    "type": "string",
                    "description": "The order ID from the ticket",
                },
            },
            "required": ["order_id"],
        },
    },
]
```